At a design agency, every new client gets its own grouping of Zoom whiteboards. The operations lead wants an internal tool that can open a grouping, look it up, rename it, remove it when the work ends and show all of them in one view.

Zoom Whiteboard calls these groupings projects. The granular OAuth scopes reference (`granular-scopes.md`) in the partner-built Zoom plugin, in Anthropic's knowledge-work-plugins repository, assigns each project endpoint a scope, meaning a permission string:

- Create a new project: `whiteboard:write:project`
- Get a project: `whiteboard:read:project`
- Update project basic information: `whiteboard:update:project`
- Delete a project: `whiteboard:delete:project`
- List all projects: `whiteboard:read:list_projects`

Each of these also has an `:admin` variant, such as `whiteboard:write:project:admin`. Listing carries its own name, `list_projects`, so the overview screen needs that scope in addition to the one for reading a single project.